# The life of a TLS tunnel in srt-proxy

srt-proxy runs the HTTP proxy of Anthropic's Sandbox Runtime on its own, with no sandboxed child, and a separate process called the decider rules on every request it would forward. The proxy terminates TLS on each CONNECT tunnel so that the decider sees the requests inside. A tunnel meets these limits in order.

**At the CONNECT.** At most 256 TLS-terminated tunnels can be open at once. A CONNECT beyond that number is answered with 503 before the 200 is ever sent.

**During the handshake.** Leaf certificates are kept for the 256 most recently used names. Every one of them shares a single key, so a name that is new costs the proxy a signature and not a key generation.

**10 seconds after the CONNECT.** The TLS handshake must be finished by now. If it is not, srt-proxy closes the tunnel and frees its slot.

**10 seconds after the ClientHello.** A tunnel that carries no request and has nothing queued for its client is closed at this point.

**While a request or response is stalled.** When a request is not all in, when it is held back, or when the client leaves a response, the tunnel is closed 300 to 360 seconds after anything last moved. A request that has arrived whole is treated differently: it may wait for its response.

**6 seconds after the last response.** With no request on the tunnel and nothing queued for the client, srt-proxy closes it. The figure is the `Keep-Alive: timeout=5` value plus 1 second.